**Can I just set `store.model_request_retention_days` to `0` and bounce my self-hosted Claude Managed Agents servers, or is there an order to follow?**

Order matters, and an upgrade comes first. An earlier release fails to start when the setting is present, so proceed like this:

1. Upgrade every server to the latest release.
2. Set `store.model_request_retention_days` to `0`.
3. Restart your servers.

This stops the records that the server keeps of each model reply. It also permanently deletes the existing ones from your database, usually within 2 hours of the last restart. Backups aren't affected and keep their copies. The cost is traceability: with the records gone, the server can no longer find the session behind a given reply.